**RFC 9728 and RFC 8414 metadata for Claude Office add-in connectors**

OAuth protected-resource metadata (RFC 9728) and authorization-server metadata (RFC 8414) are the two ways a remote MCP server can tell the Claude for M365 add-ins where users sign in. With the first, the MCP server names its authorization server. With the second, it serves the metadata on its own origin at `/.well-known/oauth-authorization-server`. One of the two is required for any connector that offers "Connect" when the add-ins are deployed through Bedrock, Vertex AI, Foundry, or an LLM gateway.